**Proposal review: splitting a Claude support chatbot into specialist conversations**

*The proposal.* A team runs one customer support chatbot on the Claude API. It now covers quotes, order lookups and cancellations, and the team suggests placing an intent classifier in front of it. An intent classifier is a separate step that reads the customer's initial query and decides where it should go.

*What the change would involve.* The team would create a decision tree. Queries would enter through the classifier and then branch into specialized conversations, for instance one for quotes and one for orders, each equipped with a system prompt and tools of its own.

*What it would cost.* Classification needs one more call to Claude, and that call can add latency. The approach is meant for chatbots whose tasks are incredibly varied, so the team should show that its workload fits that description.

*What the proposal skips.* Two less exhaustive options deserve a trial before any layer is added:

1. Optimize the current prompts through prompt engineering.
2. Give the prompt additional tools, possibly including prompt chains, and check whether the needed functionality follows.

*A side question.* The team also asked about moving to a more advanced model and worried about its higher base latency. Streaming, which displays a reply progressively as it is generated, can in some cases make that move feasible, because the gradual display offsets the longer processing time.

*Recommendation.* Try the two lighter options first, and return to the classifier if the required functionality is still missing afterward.